Publish or refine is the one decision left to the marketing manager at the end of a campaign example in claude.com's August 2026 article on monday.com. Before that point, a Claude Managed Agent called the Brand Reviewer has checked the page against brand guidelines and legal standards, flagging what needs human attention. The page itself, a new variant of an existing landing page, comes from a Landing Page Builder on Claude Managed Agents in the company's own environment. It works from a structured brief produced by a Strategist Agent built with monday Agents, all within one monday board item.